**Heavy scratch work that the final decision may not need**

Some steps in a Claude API workflow churn through large amounts of material on the way to their result, for instance scanning many files to locate one answer. The test is whether the model making the decision must see that material to judge well. If it must, the work stays where it is. If it need not, and the step is self-contained, the step can go to a subagent, with a cheaper model as an option for it.